**Q: If our gateway's model-list endpoint breaks, what happens when people open Claude Desktop? I remember the worst case being a 10-second wait.**

It depends on how the endpoint fails and on the app version, and it matters only while model discovery (the `/v1/models` call) is on. If the LLM gateway replies to that call with an error, Claude Desktop on third-party (3P) switches to your `inferenceModels` list right away. A gateway that accepts the request and then hangs is slower: the model list at launch is delayed by up to 30 seconds in Claude Desktop 19.56994.0 or later. The 10-second limit you remember applies to versions earlier than that.